Priya maintains a setup script for new hires on a backend team. Each person needs three MCP servers saved in their MCP Inspector server list, but on day one those servers are not built yet and the staging host is unreachable. She assumes any Inspector command will try to connect and fail.

The MCP Inspector CLI has three methods made for this job. `servers/add`, `servers/edit`, and `servers/remove`, each passed with `--method`, write the Inspector's catalog (its file of saved, named servers) without connecting to any server. Her script can save entries regardless of whether the servers are running:

```bash
mcp-inspector --cli node build/index.js --method servers/add --server my-server
```

These methods write only the writable catalog, chosen by `--catalog`, `MCP_CATALOG_PATH`, or the default. A `--config` file is refused. Without a global install, `npx @modelcontextprotocol/inspector` replaces `mcp-inspector`.